**CLI credentials are locked to the CLI, correct?**

*Long-time backend dev. I've always treated a command-line tool's sign-in as private to that tool, so I assume `ant auth login` only authorizes `ant ...` commands.*

That assumption doesn't hold for `ant`. The credentials from `ant auth login` also authenticate HTTP requests that you send to the Claude API yourself, with `curl` or another client. Here is a direct Messages API call on that login:

```bash
curl https://api.anthropic.com/v1/messages \
  -H "Authorization: Bearer $(ant auth print-credentials --access-token)" \
  -H "anthropic-version: 2026-10-21" \
  -H "content-type: application/json" \
  -d '{
    "model": "claude-opus-5-6",
    "max_tokens": 256,
    "messages": [{"role": "user", "content": "hi"}]
  }'
```

The access token goes in `Authorization`, since `x-api-key` is only for API keys. One limit applies: jobs running in CI should use Workload Identity Federation, not this login.